**What gets cached and where it stops**

Successive calls from an agent to the Claude API usually open with the same material: tool definitions, the system prompt and the messages exchanged so far. Prompt caching needs a marker that says how far into the prompt the stored portion extends. That marker is called a cache breakpoint, and the repeating stretch from the beginning of the prompt up to it is called the prefix.